**`issuer_url` in `explicit_url` and `inline` modes**

`issuer_url` plays a narrower role when a Workload Identity Federation issuer on Claude Platform uses the `explicit_url` or `inline` key mode: Anthropic only compares it with the JWT's `iss` claim and does not use it to fetch keys. With `explicit_url`, the key set (JWKS) comes directly from `url`:

```json
{ "type": "explicit_url", "url": "https://..." }
```

That shape fits an identity provider with no discovery document, or with internal-only discovery and a publicly reachable JWKS.